**Q: I'm a frontend developer looking at the Claude Agent SDK email agent demo. What real-time and client-side work does its UI state design call for?**

Two phases of the undated proposal's checklist cover this, and both are unchecked. The WebSocket Integration phase plans a broadcast of UI state templates when a client connects, UI state update messages, a broadcast of component templates, component instance messages, component lifecycle handlers and component action handlers.

The Frontend phase plans five pieces: a custom component loader, a UI state subscription system, a component renderer in the chat, interactive component actions and a component panel system. UI state here means persistent, structured data, and components are React components meant to re-render automatically when that data changes via WebSocket.